Chidi is investigating a slow afternoon for his company's agent. He has server-side timestamps in one table and TypeScript Agent SDK results in another, and he estimates when each request left by adding elapsed milliseconds to his own clock readings.

`SDKResultMessage`, the SDK's final result message, has a field meant for this join. `request_sent_wall_ms` is the epoch milliseconds at which Claude Code dispatched the API request, a point in time and not a duration.

```typescript
function joinKey(result: SDKResultMessage) {
  if (result.subtype !== "success" || result.request_sent_wall_ms === undefined) return;
  return { id: result.user_message_uuid, sentAt: new Date(result.request_sent_wall_ms) };
}
```

The field is present only together with `user_message_uuid`, the `uuid` of the sent message that the turn answered, and only on a success result whose turn sent an API request. Chidi's join should allow for results that lack it.